The three-tier case-set audit is a method for checking the test cases of a large eval for a Claude API application. Tier 1 runs programmatic checks over the full set. Tier 2 is a close read of a stratified sample. Tier 3 is a per-case LLM auditor, one model call for each case. The tiers are needed because the harness and grader are code that can be read end to end, while the case set may hold hundreds of items that cannot all be read inline.